**How to create a Managed Agents agent, and which beta value it needs**

A developer who wants a new agent in Claude Managed Agents sends a `POST` request to `/v1/agents` on the Claude API. Because this operation is still a beta feature, the request has to opt in by carrying `managed-agents-2026-04-01` in its `anthropic-beta` header. That header accepts many beta identifiers, but this is the one the call requires. The operation is named Create Agent.

```http
POST /v1/agents
anthropic-beta: managed-agents-2026-04-01
```